**Q: I want Claude to put in less work overall but I'm unsure which knob to turn. Is that the thinking one?**

You want `effort`. The Claude API splits this into two parameters. `thinking` decides whether Claude reasons in thinking blocks before it gives an answer. `effort`, sent as `output_config.effort` in the Messages API, decides how much work goes into the response as a whole.

Because effort applies to every output token, it reaches text, tool calls and their arguments, and thinking when thinking is active. It therefore has an effect with thinking on and with thinking off. The two controls do overlap in adaptive thinking mode, where the effort level also influences how often and how deeply Claude thinks.